Token counting and PDF support both joined the Claude API on November 1, 2024. Token counting reported the total number of tokens in a Message prior to that Message being sent to Claude. PDF support was initially offered for the new Claude Sonnet 3.5, and on November 13, 2024, it was extended to all Claude Sonnet 3.5 models.